An unfamiliar Google hostname keeps appearing in the outgoing connection logs of a meal-kit company's recipe generator. The network engineer expected Claude traffic to go to Anthropic's own addresses and is about to block it.

The hostname is the correct destination. The recipe generator uses Claude Models on Google Cloud (Anthropic managed), and on that platform API requests go to Google Cloud's gateway, which forwards them to Anthropic:

```text
claude.googleapis.com
```

Anthropic's inbound IP addresses (`160.79.104.0/23`, `153.61.224.0/22` and `2607:6bc0::/48`) are what a network connects to when it reaches Anthropic directly, and they don't apply to these API requests. Allowing them would not keep the generator working once the gateway is blocked. The engineer should leave outgoing connections to `claude.googleapis.com` open.